**Q: One of the beta header values I set on my MCP tunnel in Terraform is no longer accepted by the Anthropic API. How do I fix it?**

In the Anthropic Terraform provider, the `betas` list on an `anthropic_beta_tunnel` holds extra values that are sent in the `anthropic-beta` header. When the API stops accepting one of those values, the fix has two steps. First, correct the `betas` list in your configuration. Then apply with refresh turned off:

```shell
terraform apply -refresh=false
```

A change to `betas` alone updates the tunnel in place, so correcting the list does not destroy and re-create it.